A job that reaches completion on Claude Fable 5 yet runs longer than it needed to is a cue to change one setting. The same cue applies when you would like quicker, more interactive exchanges with the model. In both cases the adjustment is to turn down effort, the main control over the balance of intelligence, latency and cost, and lower levels still perform well on this model.